**`project_tag_keys.values` (Anthropic Python SDK, beta)**

`client.beta.organization.apps.project_tag_keys.values` handles the values that sit under a project tag key. The `create` method takes the key's ID, sends POST /v1/organizations/apps/project_tag_keys/{project_tag_key_id}/values and returns the new `BetaProjectTagValue`. The `list` method takes the same ID, uses GET on that same path, and returns the key's values as a `SyncPageCursor[BetaProjectTagValue]`.

```python
value = client.beta.organization.apps.project_tag_keys.values.create(
    project_tag_key_id, **params
)
values = client.beta.organization.apps.project_tag_keys.values.list(
    project_tag_key_id, **params
)
```